In Claude Code releases earlier than v2.1.352, a session with the sandbox on and auto mode off was one situation in which `/ship` didn't commit or push on GitLab, Bitbucket, or Azure DevOps. Switching to auto mode and retyping `/ship` is the fix there. A session that was in auto mode all along needs a manual push instead, with you tracking checks and comments on the host. The wording to recognize is `Claude Code's sandbox would stop the watch`, where the watch is Claude's follow-up on the pull request.